The suffix `_20260401` in `agent_toolset_20260401` marks a version of the Claude Managed Agents prebuilt toolset. The toolset is a versioned, static resource. A change to the underlying tools results in a new toolset version being created, so a developer who references a given version in an agent's configuration always knows exactly which tools it provides.